**zoom_events_tickets:write and zoom_events_tickets:write:admin**

`zoom_events_tickets:write` is a classic Zoom OAuth scope described as "Create event tickets", and `zoom_events_tickets:write:admin` is described as "View and manage event tickets information". In the Zoom plugin's scopes reference (anthropics/knowledge-work-plugins), both list three Zoom Events APIs: Create tickets, Update ticket and Delete a ticket. Although the admin description says "View", Get a ticket and List tickets appear under the `zoom_events_tickets` read scopes instead.